`/claude-api user-profiles` is a subcommand of the Claude API skill bundled with Claude Code. It adds user profiles, which attribute Claude API requests to end customers, to your code. With the required organization and credentials in place, run `claude update`, then run the subcommand in Claude Code in the repository that builds your requests:

```text
/claude-api user-profiles
```

Edits happen after you approve its plan, and it asks before sending API requests to test the changes. The new code sends no IDs until you turn on the setting named in the final report. An engineer should review that code.